**Q: How does the StockPilot workshop tell apart a tool, a skill and a subagent when you're deciding where a piece of logic belongs?**

Anthropic's StockPilot workshop arranges the three on a single scale that runs from cheaper and weaker to more powerful and more costly. A tool call sits at the cheap end: one function, stateless and deterministic. A skill sits in the middle and consists of instructions the agent reads on demand. A subagent sits at the powerful, expensive end, as a separate agent with its own context window and its own goal. The workshop calls this scale its decision framework and pairs it with short smell tests for decomposing its inventory agent.